Both developers at a podcast-hosting startup say they tested "the show-notes feature", yet their results disagree. One called the inner function that sends a transcript to Claude. The other hit the public endpoint, which also formats the result. They measured different things under the same name.

When building an eval for a Claude-powered flow, "the app" means that flow's entry point: the function, endpoint or script that takes a user input and produces the output that matters. Agree on it before building anything. If podcasters see what the endpoint returns, the endpoint is the candidate, and both developers should confirm that choice. They then read enough of its code to know the model, provider, system prompt, tools and output form, and measure real outcomes through it whenever that can be done safely and reproducibly.